**The ngrok plugin's tools, compared by name**

The Claude marketplace listing for the ngrok plugin names 24 tools. Sorted by prefix and verb, they fall into five groups of very different sizes.

| Group | Count | Tools |
|---|---|---|
| Documentation | 3 | `docs_search`, `docs_get_page`, `docs_get_error` |
| Resource | 2 | `get_resource`, `delete_resource` |
| Creation | 5 | `gw_create_cloud_endpoint`, `gw_create_ip_policy`, `gw_create_ip_policy_rule`, `gw_create_secret`, `gw_create_vault` |
| Retrieval | 2 | `gw_get_connection`, `gw_get_traffic_inspector_request` |
| Listing | 12 | `gw_list_agents`, `gw_list_app_users`, `gw_list_certificate_authorities`, `gw_list_domains`, `gw_list_endpoints`, `gw_list_event_destinations`, `gw_list_event_subscriptions`, `gw_list_ip_policies`, `gw_list_ip_policy_rules`, `gw_list_kubernetes_operators`, `gw_list_secrets`, `gw_list_tcp_addresses` |

Half of the named tools begin with `gw_list_`, which makes listing the largest group. In all, 19 names carry the `gw_` prefix and three carry `docs_`. The two resource tools, `get_resource` and `delete_resource`, are the only ones with neither prefix, and `delete_resource` is the only name that contains "delete."

Several subjects show up in both the creation and the listing group. IP policies have `gw_create_ip_policy` and `gw_list_ip_policies`, IP policy rules have `gw_create_ip_policy_rule` and `gw_list_ip_policy_rules`, and secrets have `gw_create_secret` and `gw_list_secrets`. Endpoints appear in `gw_create_cloud_endpoint` and `gw_list_endpoints`. Vaults are the exception among the creation tools, because `gw_create_vault` has no listing counterpart among the named tools.

The two retrieval tools have singular names, one for a connection and one for a traffic inspector request, whereas every listing tool ends in a plural noun.